Tool result clearing solves one of the two problems that old screenshots cause in a Claude API computer use agent loop. It cuts token use, and it does so without invalidating Claude's thinking blocks. It does not help with the API's limits on image count and request size, because a cleared screenshot still counts toward both. Staying within those limits takes on-demand compaction (in beta) on models with preserved thinking, or pruning older screenshots on other models.